**Built-in protections and user awareness with remote MCP servers**

The protections built into Claude don't remove the user's part when a remote MCP server is added by URL. Before setting up such a custom connector, a person should know about the risk those protections address, alongside choosing servers from trusted organizations and reviewing permission scopes at authentication. That risk is prompt injection, and it applies to these unverified services, whose tools can modify or delete data.